A flashcard app stores thousands of short definitions written by Claude. After reading that Claude's text is marked as AI-generated, its developer writes a cleanup script meant to strip invisible symbols and any tag naming his studio from each card. The script runs over the whole database and finds nothing of the kind.

There was nothing for it to find. Anthropic's text watermark, which text from supported Claude models carries, adds no tokens to the output and inserts no hidden characters. It also holds no information about the developer or the developer's organization, so no studio name or tag is tucked into a definition. The watermark leaves the meaning, quality, and readability of the text unchanged as well. Response handling does not need to change for it, so the developer deletes the script and stores each card exactly as the Claude API returns it.